Claude for Android 1.261123 is the first version of the Android app whose chat search leaves the typed terms out of the request URL. Any version with a lower number includes them in the URL. For a Claude Enterprise organization with a customer-managed encryption key (CMEK), that difference matters because terms in a URL might be recorded in logs outside the customer's key. The version threshold concerns chat search. Search boxes that look up items by name, such as the side menu's search panel, are a different case.